**Can Claude mix a fresh tool result with one it fetched for an earlier question? A concrete trace would help.**

It can when both are in the same history. Anthropic's inventory example on the Claude API, using `claude-opus-5-6` with adaptive thinking, has an illustrative trace. Turn one looked up product MUG-7 and supplier SUP-2 (lead time 4 weeks, minimum order 200 units). Turn two asks "How about MUG-9? Can both share one order?"

Claude makes a single `get_record` call, for MUG-9, which returns stock 300, weekly sales 30 and supplier SUP-2. Its thinking works out 10 weeks of stock and recalls the 200-unit minimum from the previous turn's supplier record. The answer says both products come from SUP-2 and can share an order. The records are made up.